**Need a rubric for grading Claude's legal summaries. What dimensions should it have?**

Six criteria are worth considering when you assess how well Claude summarizes legal documents:

1. **Factual correctness:** the summary matches what the document says.
2. **Legal precision:** terms and legal references are right.
3. **Conciseness:** the essentials are there in condensed form.
4. **Consistency:** summaries of different documents share a structure and approach.
5. **Readability:** the text is clear for its audience.
6. **Bias and fairness:** arguments and positions are depicted fairly.

These are suggestions you might adopt, not a fixed standard. They help because summary evaluation often lacks objective metrics and readers differ in what they value.